An application can't compose its own thinking blocks for a Claude API request; the block it sends has to be the one Claude returned. If the code reconstructs such a block and leaves out the signature, the API rejects the request with a 400 `invalid_request_error`. Returning the response's original block resolves the failure, which appears as:

```text
messages.{i}.content.{j}.thinking.signature: Field required
```